**When the warning above the message box appears**

Writing an onboarding guide for new paralegals, Owen wants to say how far into their allowance they will be when Claude Desktop warns them. The firm's LLM gateway reports several limits, and he has heard conflicting numbers from colleagues.

The numbers depend on the version. In Claude Desktop 20.3155.0 or later, the notice above the message box appears from these shares used:

- **5-hour limit**: 90%
- **Weekly limit**: 75%
- **Spend limit**: 75%, and again from 95%

Someone past these shares on several limits sees a notice about the limit they're closest to. Before version 20.3155.0, the notice appears from 75%, and again from 95%, of any limit. So a paralegal at 80% of the 5-hour limit alone is warned on an older version and not yet warned on 20.3155.0 or later.